**Q: Am I right that the idea-generation skill in anthropics/financial-services sets a higher bar for shorts?**

Yes. According to the skill, short ideas, which are bets against a stock, need higher conviction, and it gives two reasons: timing is harder and the risk is asymmetric. It sets a separate condition for contrarian ideas, those that go against the prevailing market view. They need a catalyst, an event or development that can cause the value to be realized. The skill's reasoning is that "being early without a catalyst is the same as being wrong". Both points are among the notes that accompany the skill's stock screening workflow.